A server's era in the Model Context Protocol (MCP), either modern (revision `2026-07-28` and later) or legacy (`2025-11-25` and earlier), belongs to the server and not to an individual request. Clients SHOULD cache the determination for the lifetime of the server process on stdio, or of the origin on HTTP. They MAY also persist it across restarts of the same server configuration, re-probing if the cached assumption later fails.